**Our logs show `prefix_binding_mismatch` entries on requests that returned normally. What are they telling us?**

They appear when `thinking.block_binding.prefix_mismatch_behavior` is `"drop_block"`, a setting you can use in production so requests succeed even when a condition for kept thinking doesn't hold. It needs the `thinking-binding-controls-2026-08-01` beta header. The Claude API lists every dropped thinking block in the response's `input_transformations` array with `reason: "prefix_binding_mismatch"`.

Read each entry's `path`. If it falls in a kept turn, meaning one that follows the compaction block, a condition failed for that turn's thinking. Verify that every compaction since that thinking ran on a model with preserved thinking, that kept turns directly follow the summarized messages unchanged, and that `system` and `tools` stayed the same.